No sign-in flow, no renewal, just one long string copied from a settings page: that is all Aisha's code-hosting service gave her for its MCP (Model Context Protocol) server. She is a solo developer who wants an agent to read her repositories, and the OAuth fields she had been looking at didn't match what she holds.

A `static_bearer` vault credential fits an MCP server that authenticates with a fixed token, such as an API key or a personal access token. She creates it with the Claude API's beta endpoint `POST /v1/vaults/{vault_id}/credentials`:

```json
{
  "auth": {
    "type": "static_bearer",
    "token": "PERSONAL_ACCESS_TOKEN",
    "mcp_server_url": "https://code.example.com/mcp"
  }
}
```

Both `token` and `mcp_server_url` are required. The `token` is what gets sent to the MCP server, and it must be 1 to 8192 characters long with no control characters.